An on-call engineer at a food-delivery company wants an alert when a collection of Claude plugins fails to pull from its Git repository. The first draft fires on anything other than success, and it keeps flagging a collection that has no repository at all.

The field to read is `sync_status` on the plugin marketplace object in the Claude Enterprise Plugins API. It holds the outcome of the most recent synchronization: `success`, `in_progress`, `failed_content`, `failed_transient`, `failed_auth`, or `failed_limits`.

It is `null` until a synchronization is first attempted. For a marketplace whose `source` field is `manual`, that attempt never occurs, so the value stays `null`. The alert should match the four `failed_` values and skip `null` and `in_progress`. `GET /v1/organizations/plugin_marketplaces/{marketplace_id}` with the `read:plugins` scope returns the object.